To open the setup wizard for a Claude for Government organization, an owner looks in the organization admin portal for the notice about unfinished setup. As long as setup is incomplete, the portal displays a banner with the text **A few steps remain before your team can use Claude**. The wizard opens when the owner clicks the banner's **Resume setup** control.